**Adapting an agent definition from the Claude API guides**

Which Claude model runs and where, and which AWS permissions the sessions act with, must both be settled when an agent is created in the Claude Managed Agents beta on Amazon Bedrock. A definition copied from a Claude API guide therefore needs changes. The first answer is an ID whose prefix, such as `eu.` or `global.`, determines where the model runs. The second is a role that sessions run as unless they name another. A new agent needs both: an inference profile ID and an IAM role.